Halfway through a creation form in the Claude Console, a developer for a community theater pauses at a switch. He only wants a local test of Claude reaching the theater's private seating-chart tools, and he intends to paste the credentials into his terminal by hand. Should the switch be on?

He is creating an MCP tunnel, the Claude Platform feature (research preview, access by request) through which Claude calls a private MCP server. The switch is **Set up programmatic access**, and for his plan it stays off.

The reason is that the MCP tunnels quickstart uses manual credential provisioning, the shortest path for local testing. He clicks **New tunnel**, names it, leaves **Set up programmatic access** off, and afterward opens the tunnel to copy its domain and token himself from the **Connection** section.